**Q: Claude on iOS gave me some coffee shops. How do I get directions to one without retyping the name somewhere?**

Use the map. Locations that Claude suggests in the iOS app can be displayed on an interactive map, and a request such as "Show me coffee shops within walking distance on a map" asks for that view directly.

Tap any location on the map to see more details about it. When you've picked one, select it to open it in Apple Maps for navigation, which gets you turn-by-turn directions.

Suggestions based on where you currently are depend on Claude having access to your location, which it requests if you haven't granted it yet. Members of Team or Enterprise plans can't access the location tool at this time.